**Playbook: a Claude Enterprise group keeps reaching its spend limit**

A group spend limit in Claude Enterprise is a monthly per-user amount assigned once to a whole group and inherited by each member. Mid-to-large organizations start with it because no other limit scales as well. Sooner or later a group presses against it, and raising the number automatically is the wrong first move.

**Notice it early.** Check group consumption every week while the rollout is new, then once a month. Time at limit on the Usage page shows which groups consistently approach their limit.

**Confirm which limit is in force.** Some members belong to several groups with different limits. For them, the Multi-group spend limit setting, found under Spending defaults, determines whether the higher or lower figure governs. The comparison includes the seat-type default limit as well as the group limits, so the amount in force for such a member may differ from the limit on the group being examined.

**Find out what the spend buys.** Run a smart report scoped to that group to see what its usage is producing, or send the group a short survey and ask directly.

**Choose a response.**

- A lower effort cap may be the right fix.
- Clearer guidance on which model to use may be enough.
- When the report shows high-value work, raise the limit. Members who sit at their limit are often the organization's top adopters.